Four infringement issues get a flag and no opinion when Claude builds a patent infringement chart with Anthropic's legal skill. They are willfulness, divided or joint infringement (§271(a)), inducement (§271(b)), and contributory infringement (§271(c)), which concerns a component especially made for infringing use. The rule does not belong to invalidity charts. It appears as Step 5 of the patent workflow in the `/claim-chart` skill, part of the litigation-legal plugin in the claude-for-legal repository.